**How to prepare an SMS sender with the Sent connector for Claude**

Sent is a connector in the Claude marketplace for messaging over SMS, WhatsApp and RCS. These steps combine its compliance, account and Sender Profile features.

1. **Ask about requirements.** The Sent listing offers this example prompt: "What do I need to set up a 10DLC sender in the US?" The connector checks SMS sender requirements by country and number type. 10DLC is one such type, and the others are toll-free, short code, local, mobile and alphanumeric sender ID. The tool is `compliance.requirements`.

2. **Request a setup plan.** The connector can produce a plan with the required fields, using `compliance.setup_plan`.

3. **Review the account.** Claude can check account details, balance, onboarding and KYC (know your customer) status. The account tools include `account.get`, `balance.get` and `onboarding.status`.

4. **Look at Sender Profiles.** These are the organization's profiles in Sent. The listing says the connector can create, list, view, update and delete them and check channel readiness for each one. Its tool list includes `sender_profiles.list` and `sender_profiles.get`.

5. **Read the warnings before changing a profile.** Per the listing, creating a Sender Profile can claim a phone number and incur registration fees. Deleting one can disconnect WhatsApp and release its numbers.

6. **Submit documents in the Sent dashboard.** Required documents are submitted there.

Feedback about the connector can be sent to the Sent team through `feedback.send`.